`onChatNewMessageNotify`, `onChatMsgDeleteNotification` and `onChatPrivilegeChanged` are the chat callbacks of `IZoomVideoSDKDelegate`, the session event interface in the Zoom Video SDK for Linux. The first parameter of each is an `IZoomVideoSDKChatHelper*`, the chat messaging helper. According to the API reference in the partner-built Zoom plugin (anthropics/knowledge-work-plugins), what follows is, respectively, a message object, a message ID with a delete type, and a privilege type.

```cpp
virtual void onChatNewMessageNotify(IZoomVideoSDKChatHelper* pChatHelper,
                                   IZoomVideoSDKChatMessage* messageItem) = 0;
virtual void onChatMsgDeleteNotification(IZoomVideoSDKChatHelper* pChatHelper,
                                        const zchar_t* msgID,
                                        ZoomVideoSDKChatMessageDeleteType deleteBy) = 0;
virtual void onChatPrivilegeChanged(IZoomVideoSDKChatHelper* pChatHelper,
                                   ZoomVideoSDKChatPrivilegeType privilege) = 0;
```